# Worked example: fixing a layout bug across three devices with Remote Control

Priya is fixing a broken checkout page with Claude Code. She has Remote Control on, which connects the session on her laptop to claude.ai/code and the Claude mobile app.

**At her desk.** In the terminal, she asks Claude to investigate, and the work is handed to subagents. She leaves the laptop running and goes to a meeting room.

**On her phone.** The Claude app shows the same conversation, with the subagents' progress kept current. Progress of dynamic workflows syncs the same way. She photographs a whiteboard sketch of the intended layout and attaches it with no caption, which is allowed. Claude sees the photo directly, as part of her message.

**In a browser on another computer.** At claude.ai/code she attaches a CSV of test orders. A file that is not a photo takes a different path: Claude Code downloads it to her laptop and hands it to Claude as an `@` file reference. She then types `@` in the message box, and paths from the project on her laptop appear as suggestions. Her laptop's MCP servers, tools, files and project configuration are all usable from this browser.

**An interruption.** The laptop goes to sleep partway through. When Priya wakes it and it is online again, Claude Code reconnects without any action from her. A network drop is handled the same way. Automatic reconnection has exceptions, which are documented as Remote Control's limitations.

**Back at the terminal.** The messages she sent from the phone and the browser are in the conversation, and she types the next one at the keyboard.